**I run IT for our company, and I'd rather not learn yet another console just to decide who gets Claude's connectors. Can I handle that from our identity system?**

Yes, if your identity provider is Okta. Enterprise-managed authorization, a generally available Claude feature for Team and Enterprise accounts, lets admins provision MCP connectors through the organization's identity provider. MCP connectors are Claude's links to services such as Notion or Linear. Anthropic's changelog says that IT controls connector access "in the system it already runs, starting with Okta." Okta is therefore the first supported identity provider, and it is the only one that the announcement names.